**How search indexing works under a customer-managed key on Claude Enterprise**

A customer-managed encryption key (CMEK) is a key that a Claude Enterprise organization supplies so that covered data, such as chat content and project attachments, is encrypted with it. Adding the key and having it apply are separate events: the key takes effect up to a day after you add it. That delay determines which search index entries your key protects.

Once the key is in effect, any chat or project file that someone adds or updates is indexed for search under your key. Content indexed before that point is treated differently. It remains under Anthropic's key until it is updated or deleted, and revoking your key does not lock it.

Two groups of content fall into a gap, and search might not return them until they are next updated. The first group is whatever was added on the day you added the key. The second exists only for organizations that added their key before December 10, 2026, and consists of content added between key setup and that date. An organization that adds its key on or after December 10, 2026 has only the first group to consider.

Consider an organization that added its key well before December 10, 2026. A project file uploaded a week after setup, still ahead of that date, might not appear in results until its next update. A chat from the setup day itself carries the same caveat. By contrast, a project file uploaded in January 2027 falls in neither gap and is indexed under the organization's key.